A support engineer at an invoicing company keeps asking what the agent did during a particular run, and the developer has been pasting terminal output into chat. Each Claude Managed Agents session has a trace at a URL built from its session ID:

`https://platform.claude.com/workspaces/default/agents/sessions/<session_id>`

A Ruby SDK application can print the link as soon as `client.beta.sessions.create` returns the `session` object:

```ruby
puts "Trace: https://platform.claude.com/workspaces/default/agents/sessions/#{session.id}"
```

The `default` segment is correct only when the API key is in the Default workspace. The invoicing company's key belongs to another workspace, so its developer puts that workspace's ID in place of `default` and leaves the rest of the path unchanged. The resulting link goes into the support ticket next to the session ID.